The proxy won't start. A volunteer at a community radio station was pointing Claude at the station's playlist server and typed `route:` in the configuration, leaving off the final letter.

`mcp-proxy`, the proxy in the Claude Enterprise MCP tunnel stack, refuses to start when its configuration holds a key that it doesn't recognize. The field is named `routes`. It is the only required field, and it has no default. Each entry maps a route name to an address of the form `scheme://host:port`, with no path after the port. A complete minimal configuration for the station looks like this:

```yaml
routes:
  playlists: http://playlists.internal:8080
```

Everything else is optional, with one condition: an `https://` route also needs `upstream.tls.include_system_cas: true` or `upstream.tls.ca_file`.